The property names `.with_raw_response` and `.with_streaming_response` mark the two routes to the HTTP response in the Anthropic Python SDK. Calling a method through `.with_raw_response` gives you headers and other metadata. Calling it through `.with_streaming_response` lets your code stream the response body itself. Despite its name, the second property is not the feature for receiving Claude's output as events; event streaming is handled separately.